**Q: A colleague told me the ip-legal fto-triage skill will never say "no infringement," even when the chart looks clean. True?**

That's true. The freedom-to-operate triage skill in Anthropic's claude-for-legal repository never concludes "no infringement." It gives one of three outcomes, and each one requires an attorney:

- "Product practices every element of Claim X as written; attorney review required before proceeding."
- "One or more elements are not clearly present; attorney review required to assess literal infringement and doctrine of equivalents."
- "Claim construction is dispositive on element [Y]; attorney construction required before proceeding."

A chart with missing elements therefore still goes to an attorney, and the skill never concludes that a product is clear to launch.